**Mid-conversation downgrade to Claude Opus 5: will it error?**

*To save money, I'd like to start hard tasks on Claude Fable 5.2 and hand follow-up turns to Claude Opus 5. The history has thinking blocks in it. Do I get an error, or does Opus pick up the reasoning?*

Neither. The request succeeds, but Claude Opus 5 can't read thinking blocks from Claude Fable 5.2. The API drops them before the model receives the conversation, and the dropped blocks aren't billed. Whether a router or a fallback makes the move, expect the turns after the switch to run without Claude Fable 5.2's reasoning. The opposite direction behaves differently: Claude Fable 5.2 reads Claude Opus 5's blocks, so moving from `claude-opus-5` onto `claude-fable-5-2` keeps the earlier reasoning.